Guessing at settings has cost Rafael an afternoon. He is building a sailing-club regatta assistant on the Claude API and wants it to use a marine-forecast company's hosted tools, but he started typing configuration before reading anything the company published.

The company's offering is a remote MCP server, which provides remote access to tools through the MCP protocol, and Claude Platform reaches it with the Anthropic MCP connector API. Connecting begins with a reading step: review the documentation for the particular server you intend to use. For Rafael that means the forecast company's own pages about its server. Only afterward come the other two steps, which are making sure he has the necessary authentication credentials and following the company's server-specific connection instructions. He should also look at the server's security practices and terms, and connect only if he trusts it.